**Seven ways a small business report goes wrong**

A report can set an unfinished period against a complete one, count one sale twice, or let an inactive group vanish where a zero belonged. Its breakdown can fail to add up to the total, or a plausible number can stand in for one that was missing. The owner can be asked the same questions again about a report already saved, or be handed a table before any conclusion. These seven failure modes make up `gotchas.md`, the reference file that Anthropic's Small Business plugin supplies for its report-builder skill.